**Q: Can my Claude Code cloud session read a committed file from a public GitHub repo that isn't attached to the session? I assumed the repository scope would block everything.**

It can, through `raw.githubusercontent.com`. In Anthropic-hosted sessions, committed files from public repositories arrive from that domain, and its traffic doesn't go through the GitHub proxy, which is the component that enforces repository scope. The security proxy, the HTTP/HTTPS proxy for the VM's outbound internet traffic, handles it instead.

`raw.githubusercontent.com` is on the default allowlist of domains that cloud sessions may reach. The condition is your environment's network access setting: the files stay reachable as long as that setting allows the default allowlist.